# How to read an agent view row that is stopped, stuck or waiting

In Claude Code, `claude agents` opens agent view (research preview), where each row is a background session: a conversation that runs without an attached terminal. Releases v2.1.247 and v2.1.248 made rows explain their state.

1. **The row is stopped with `ended while the background service was off`.** Version 2.1.248 introduced this for a session that was not waiting on your input and is found dead more than 48 hours after its last activity, for instance after the machine was off for days. Press `Enter`, and Claude Code asks before resuming the saved conversation. Previously the session surfaced at the top of the list as a fresh failure, and one `Enter` pulled the old conversation into the foreground.

2. **The row shows `Open in a terminal`.** You resumed this stopped session's conversation in another terminal. Version 2.1.248 refused the open with `Can't open — this session is running in another terminal` and stopped listing the row under `Working`. Older releases started a second process that wrote to the same conversation.

3. **The row names a hook event and a schema error.** The session is waiting on a permission decision, and a `PermissionRequest` or `PreToolUse` hook printed an invalid answer. Before v2.1.248, only the pending request appeared.

4. **Opening produces no output, on Linux or WSL.** The session's terminal host process may have died. Version 2.1.247 made such a session fail within seconds with the reason. The open ends after about ten seconds with a restart offer, and `Enter` on the row restarts the session with its conversation. From the shell, `claude attach <id>` reports the cause and exits. Earlier, the screen showed `opening… · esc to cancel` indefinitely and `claude attach <id>` waited with no error.